Some computer use agent loops can carry out just one action between API calls, yet calls to the `computer_toolset_20260801` toolset often arrive several to a turn as a batch action. The Claude API lets such a loop cap each turn at no more than one member `tool_use` block, meaning a single click, key press, screenshot or other action. The cap is switched on in `tool_choice` by giving `disable_parallel_tool_use` the value `true`.